A genealogy website keeps transcribed parish registers as `.txt` files on its server, and its PHP developer wants to send one to Anthropic so that Claude can work with it. The Claude Files API stores uploaded files for this purpose. It is out of beta, so with Anthropic PHP SDK 0.43.0 or later the code calls `$client->files` and sends no beta header.

Uploading from disk takes two moves: open the file, then wrap the handle in a `FileParam`, the SDK's class for upload content.

```php
use Anthropic\Core\FileParam;

$file = $client->files->upload(
    file: FileParam::fromResource(fopen('register.txt', 'r'), contentType: 'text/plain'),
);
```

The wrapper is required. The `file:` argument accepts a `FileParam` or a string, so passing the result of `fopen()` straight in raises a `TypeError`.